**Q: How do I turn on the malicious-content check for skills in Claude Enterprise? Does it cost extra?**

It may already be running. Skill and plugin scanning is on by default for Enterprise organizations that hadn't chosen a setting before October 2, 2026. If it's off, an Owner or Primary Owner can enable it:

1. Open **Organization settings > Plugins & skills** (claude.ai/admin-settings/skills) and select the "Policy" tab.
2. Turn on **Skill and plugin security scanning**.

After that, every new skill and plugin upload or edit in your organization is scanned automatically, and there is no extra cost. Scanning doesn't apply to organizations using CMEK, ZDR, or HIPAA configurations.